Japan, India and Australia were the subject of a session scheduled for 11 June 2026 in Tokyo, titled "Same model, three different worlds: Japan, India, Australia." Its listed speakers were Jason Bigman (Anthropic), Rye Smith (Spruik Co.), Sumeet Doshi (HaemoLink) and Yuta Hayashi (Determinant, Inc.). It shared a track with "What happens when domain experts can finally build" and the Japanese-language "How to integrate Claude into your daily life." That track was the Builder stage at Code with Claude: Extended Tokyo.